**Settings that one policy controls as a whole (Enterprise Admin Console)**

OpenTelemetry settings, the token limit, the banner, Auto mode rules, and Claude.ai data import settings share a special rule in the Enterprise Admin Console for Claude Desktop 3P. For each of them, only the user's highest-ranked permission policy that sets any part of it applies. The parts that this policy leaves unset keep the organization-wide value, even if a lower-ranked policy of the same user sets them.